**Q: I remember reading that memory cut Rakuten's agent errors by 97% and made them cheaper too. Do I have that right?**

Yes, with the conditions attached. The numbers come from a Rakuten pilot, as reported by Yusuke Kaji, General Manager of AI for Business, in a Q&A with Anthropic about Claude Managed Agents. Rakuten's agents with memory remembered what had gone wrong in past sessions and avoided repeating those mistakes. In the pilot, it was initial critical errors that dropped by 97%. Cost and latency were down more than 30%, and Kaji said this came without any loss in output quality.